**Q: Our outside counsel changed, the handbook moved, and I suspect other housekeeping is stale too. Where does claude-for-legal's employment plugin keep that sort of thing?**

Five groups in the employment-legal plugin's practice profile hold those details, all editable through `/employment-legal:customize`:

- **People** lists HR partners, the people team lead, outside counsel, the escalation chain and the investigation sponsor.
- **Handbook** holds the handbook file path, the approach to state supplements and the review cadence.
- **Investigation preferences** covers privileged labeling, interview protocol and audience-specific summary templates.
- **Workflow** covers matter workspaces, leave tracker cadence and expansion project paths.
- **Integrations** records the status of HRIS, Slack and document storage, along with fallbacks.

Your new outside counsel goes under People, and the new handbook path goes under Handbook.